**Q: Got a prompt I can paste into Claude Cowork for retro prep?**

Here is one that produces both the retro and the on-call handoff:

```
Read the just-closed Linear cycle and two weeks of #team-platform and #oncall-platform. Write the sprint retro (shipped, slipped with reasons, themes worth discussing) and a separate on-call handoff (open alerts, toil, what the next rotation should watch). Pull quotes where they help. Keep each section to what's discussable in a 30-minute meeting.
```

Replace `#team-platform` and `#oncall-platform` with your own channels. Add the Linear and Slack connectors in Claude Cowork first, and set a working folder that holds your retro template so Claude can read the format there. The prompt works with or without the Engineering plugin.